Preserved thinking is used by Claude Fable 5.2, and it ties the thinking blocks in a conversation to the history that came before them. If harness code changes the system prompt, the tools, or an earlier message between requests, the thinking blocks that follow the changed point become invalid. The two APIs differ in their default response: the Messages API rejects the request, and the Message Batches API drops the invalid blocks.